A communications coordinator wants regular status reports during a long incident without flooding the channel, and she also needs a version for customers. The `incident-sitrep` skill of the claude-tag-oncall plugin for @Claude in Slack treats its sitreps, or situation reports, differently depending on how they start. One that somebody asks for goes in the asking thread. Scheduled ones go top-level in the incident channel, run hourly or slower, and are shorter. When nothing has moved, a scheduled run posts a "no change" one-liner, and the schedule stops by itself at resolution, so she has nothing to switch off. Customer-facing, exec and support versions are produced for a person to review and send, which leaves the sending of the customer version to her or a colleague.